**Which credential can send which linked billing request?**

Many `403` refusals in linked billing (Claude Platform OAuth, beta) trace back to how the request authenticates. A connection ties a customer's Claude organization to one of your user profiles through one specific app, and the credential has to match it.

| Credential | Outcome or rule |
| --- | --- |
| Operator service account of the app that the customer linked through | One of the two credentials that a request billing the profile must use |
| Access token of the current connection | The other one |
| Service account of another of your apps, which the customer hasn't linked through | 403 `user_profile_billing_not_authorized` |
| Access token from a connection that has ended | Can get that `403` or 401 `authentication_error`, even after the customer links again |
| Customer's access token with `bill_to: "self"` | Wrong choice; send self-paid requests as your operator service account |

`user_profile_billing_not_authorized` says that no connection lets the request bill the profile it names, and gives no reason. Inspect the request before anything else: it must also name the profile that this customer linked. A new connection can't repair a wrong request.

A token is valid only for the connection that issued it, so replace the stored token after a relink.

The code alone may not point to the credential. A wrong credential for a customer who also isn't linked fits both `user_profile_billing_not_authorized` and `user_profile_not_billable`, and either can come back. Handle the two together and check both lists of causes.

Paying yourself, with `bill_to: "self"` in `billing_policy`, serves a refused customer at your cost, unless Anthropic has limited your organization to billing customers.